**Finding peers for a tear sheet**

Peers for a company can come from the user or from S&P Global data. If the user names none, the options are the peer data returned by the tools or a sector-based search using the competitors tool. A user-named peer instead gets its own explicit queries for financials and multiples. Three tear-sheet types depend on this peer set: Corp Dev, IB/M&A and Equity Research. The tear-sheet skill in S&P Global's plugin (anthropics/financial-services) refers to these peers as comparable companies, or comps.